**Q: Is swapping the model string really all it takes to get on Claude Sonnet 5.6? Our Messages API traffic goes through an internal gateway.**

A: The string is only the first step. Change the model ID to `claude-sonnet-5-6`, then confirm that each layer of your stack supports it: your platform, deployment, region, SDK, and that gateway. This check is the same whether you come from Claude Sonnet 5.5, 5, 4.6, 4.5 or 4, or from Claude Haiku 5.5 or 4.5. Each starting model also has further migration steps of its own. Run the migrated code in a development environment first, and switch production traffic only after that test. Agents on Claude Managed Agents follow separate steps for moving to a new model.